The current Claude lineup, made up of Claude Fable 5.2, Claude Opus 5.6, Claude Sonnet 5.6 and Claude Haiku 5.5, counts honesty among its strengths. Anthropic lists honesty as one of six areas where these models excel. The other five are reasoning, coding, multilingual tasks, long-context handling and image processing. The claim covers the current models as a group rather than singling out one of them.